**Capacity planning question: we have five Claude workspaces. How many MCP tunnels can be active, and how do I count what's already used?**

Ten, counted across the whole organization. Each MCP tunnel is created in a single workspace, but the cap of 10 active tunnels is organization-wide, so your five workspaces draw from one allowance. If one workspace runs six active tunnels, the other four have four to share.

Counting takes some care. The **MCP tunnels** list in the Claude Console and the MCP server picker for Claude Managed Agents both show only the tunnels in the workspace you currently have open. Tunnels elsewhere still use up the cap while staying out of view, so check every workspace and add up the active ones.